A list of claude.ai projects often contains some that were archived and some that were deleted, and the two states lead to different outcomes when labels like `team` are checked or changed. For an archived project, both reading and setting go through as they would for any other project. For a deleted project, the request fails with a `404` error. An archived project is also distinct from an archived tag key or value, which prevents setting a removed tag again. This is how the Admin API's project tag endpoints behave in their beta for eligible Claude Enterprise organizations.